A developer at an events-ticketing company is setting up a lead agent with helpers for venue research and seating plans. The project doesn't run on Amazon Bedrock, and the developer keeps trying extra request headers, assuming that agent teams need a special opt-in of their own.

Outside Amazon Bedrock, the `multiagent_20261001` type in Claude Managed Agents needs the `managed-agents-2026-04-01` beta header. That type is the value in an agent's `multiagent` block that lets a coordinator delegate to a roster of agents and start background workflow runs. The SDK sets the header automatically on all `client.beta.agents.*` and `client.beta.sessions.*` calls, so Python code calling `client.beta.agents.create()` already sends it, and multiagent requires no additional header. If the API rejects the type, the step is to read the returned error and leave the beta headers unchanged. Bedrock is different: it accepts only the `coordinator` type.